**Keeping a risk framework, instructions and memory attached across vendor reviews**

Teams that review vendors often want Claude to keep the same risk framework, the same instructions and its memory each time they return to the work. Claude Cowork supports this starting from the folder of review files that Claude already has access to. The step to take is to create a project from that working folder, which holds all three in place.